At a logistics company, the network team moved the internal gateway that carries outbound API traffic, and the old address now answers by pointing callers to the new one. Kenji notices that one Python job that calls Claude carries on as before, while an older job stops at the forwarding response. Both use the Anthropic Python SDK, in different versions.

The difference to check is redirect handling. A redirect is an HTTP response that tells the client to repeat its request at another address. Version 0.12.0 of the Anthropic Python SDK, released on 2024-01-25, made the client follow redirects by default. Kenji's older job is on 0.11.0, which came out before that default was enabled. Upgrading it to at least 0.12.0 gives it the behavior, and because it is the default, he has no option to switch on.